**ARAG Spain Insurance Products: what the connector is**

ARAG Spain Insurance Products is a connector in the Claude marketplace that brings ARAG insurance into AI conversations. Its purpose is to help a user find out which ARAG products in Spain may suit their needs and to explain in plain language what protection those products give. InfiniteWatch publishes and operates it, with ARAG's authorisation.

The marketplace listing describes three ingredients. The first is product information that ARAG has approved. The second is guided qualification, in which the user is asked questions to check initial suitability. The third is access to ARAG pricing services. According to the listing, this combination keeps answers grounded in official information.

At launch the connector supports one product, ARAG Home Rental, which is designed for landlords of residential properties in Spain. The listing says that more ARAG products may be added in future phases.

ARAG Home Rental has two components. One is protection against unpaid rent. The other is legal assistance, which extends to tenancy disputes, property-damage claims, repair and maintenance services, neighbours, owners' associations and other issues related to being a landlord. This summary does not settle what a policy pays for: cover, limits, deductibles and exclusions are all subject to the General and Particular Conditions.